To trim storage for a code-review service built on Claude, an operator wants review files in the company's S3 bucket cleared sooner than the roughly seven years he sees configured.

The Enterprise Frontier Safeguards (EFS) bucket Terraform file controls this with `review_expiry_days`: default 2555, whole numbers from 1 to 9999. It covers cases, summaries, notices and the company's own responses, counting from when each file is written or replaced; summaries go after `transcripts_expiry_days` if that is shorter. He adds this to the apply command:

```bash
-var "review_expiry_days=<days>"
```

Two cautions shape the number. A file expires even while its review is unfinished, so the value should exceed the time to respond to a case by at least 8 days; Anthropic can supply that time. And the new number governs files already stored, so lowering it can expire older files and remove earlier versions.